**Executive summary: bringing an internal MCP server to claude.ai**

*What is proposed.* Our support knowledge base is served by a private Model Context Protocol (MCP) server. A Claude Enterprise MCP tunnel would let members use it in claude.ai as a custom connector.

*What is out of scope.* This tunnel covers claude.ai only. If engineering later wants the same server from the Messages API or from Claude Managed Agents, that calls for its own MCP tunnel on Claude Platform, set up separately.

*How the work proceeds.* After Anthropic has given our organization access, three steps run in a fixed order:

1. An Owner opens `https://claude.ai/admin-settings/tunnels` (**Organization settings > Tunnels**) and creates the tunnel and its tokens.
2. The infrastructure team uses those tokens to run the tunnel stack, a few containers from Anthropic's published images, in our network.
3. The Owner goes to **Organization settings > Connectors** and adds the connector.

Step 2 cannot begin before step 1, because the stack runs with the tokens that the Owner creates.

*What the connector points to.* The tunnel gets a domain of the form `abc123.tunnel.anthropic.com`. We name a route to the server, and that name is placed in front of the domain as a subdomain. A route called `docs` and a server path of `/mcp` give `https://docs.abc123.tunnel.anthropic.com/mcp`.

*Who can use it.* Only the organization that created a tunnel is served by it, so ours serves us alone. The tunnel does not authenticate callers, however, so the plan includes requiring OAuth on the server itself.